**RF.2 and RF.3 in the ELA reference of `k12-lesson-plan-creation`**

The English language arts reference of `k12-lesson-plan-creation`, a skill included with Claude for Teachers, states that "The cited standard matches the skill taught". A hearing/blending lesson, which is oral and uses no print, cites the phonological-awareness standard family, for example RF.2. A decoding/spelling lesson cites phonics, RF.3. RF stands for the Foundational Skills standards used in K–2. A lesson whose scope says "oral identification only" never carries a decode-words standard.